**Q: Which flag turns on source references for the web search tool in the Claude Messages API? I can't find one in the tool definition.**

You don't need a flag, because citations are always on for web search. They appear in a `citations` array on the answer's `text` blocks, and each entry has the type `web_search_result_location`:

```json
{
  "type": "web_search_result_location",
  "url": "https://en.wikipedia.org/wiki/Claude_Shannon",
  "title": "Claude Shannon - Wikipedia",
  "encrypted_index": "Eo8BCioIAhgBIiQyYjQ0OWJmZi1lNm..",
  "cited_text": "Claude Elwood Shannon (April 30, 1916 – February 24, 2001) was an American mathematician, electrical engineer, computer scientist, cryptographer and i..."
}
```

The `url` and `title` identify the cited page. The excerpt in `cited_text` holds at most 150 characters of the cited content. Keep `encrypted_index` too: it is a reference that has to go back to the API when the conversation continues.